# Troubleshooting: missing or misplaced stubs in Claude Code mod tests

These entries cover tests run with `claude plugin test`, where `$` fires events at a mod and `on` registers stubs that answer in Claude Code's place.

**`on("ui.render") after the test first called $`.** The test called `on` too late. Move all stub registrations above the first call on `$`.

**`no implementation for clock.now`.** The mod called `$.clock.now()` and nothing answered. Calls to `$.clock` need the kit's mock clock, so add `mock.clock(on)`. By contrast, `$.ui.invalidate`, `$.state`, and `$.session.append` work with no stub at all.

**`no implementation for ui.render`.** The mod's `ui.render` hook returned `next(e)`, for example to draw nothing while Claude is idle, and the mount failed. This happens before Claude Code v2.1.321, where a `ui.render` stub is required. From v2.1.321 on, the same mount succeeds with no stub.

**Setup code in `session.start` never ran, and nothing failed there.** Check whether the hook calls `$.command.register`. If no stub answers it, the call rejects with `no implementation for command.register`, and the kit skips the hook, dropping everything after the call. The test isn't failed at that point, and `the engine reported:` lists the skipped hook only when a later check fails. Add this stub:

```typescript
on('command.register', () => ({ value: undefined }))
```

**The test passes, but a call may be unanswered.** A passing result can hide a `no implementation for` error. Every call that fails with that message needs its own stub.